After an upgrade of Anthropic Sandbox Runtime (srt) on Windows, `initialize()` and `checkDependencies()` may report that a different release set up the sandbox, with nothing granted or run. This happens on moving to the release that retains write grants on project directories across sessions, which raised the recorded setup version from 2 to 3. No uninstall is needed first, and this is the only reinstall that release asks for. The in-place remedy is to repeat the setup command and accept its UAC prompt:

```powershell
npx @anthropic-ai/sandbox-runtime windows-install
```